**Our Claude Enterprise MCP tunnel allows three tunnel clients, so surely it allows three certificate authorities too, one per install?**

No, those are two separate limits. All installs together may run at most three tunnel clients, one for each pod or host. Certificate authorities (CAs) are capped lower: a tunnel holds no more than two.

What consumes a CA slot is an install that uses a setup token, because each such install adds a CA to the tunnel. Two clusters deployed with setup tokens therefore fill both slots. An added Docker Compose host is different. Setup isn't run there, and it uses the first host's server certificate and CA, so it brings no CA of its own.